**Status 429 and the separate limit on Claude Academy enrollments**

HTTP 429 from the Admin API's `GET /v1/organizations/academy/enrollments` says that the organization sent too many requests. The endpoint, which lists members' Claude Academy course enrollments, has a limit of its own in addition to the Admin API's rate limit. Read the `retry-after` header, wait that number of seconds, and try again. Requests should go out one at a time. Like the endpoint's other errors, the 429 follows the standard Claude API error format.